Property managers using a maintenance portal choose which fields to pull from tenant messages, so the .NET developer behind it has no fixed class for the result. He assembles the shape at runtime and wants Claude to follow it.

Structured outputs fit: the Claude API conforms its response to a JSON schema sent with the request. In the Claude C# SDK, a raw schema is a `Dictionary<string, JsonElement>` assigned to `JsonOutputFormat.Schema`, nested inside `OutputConfig`. Each key's value comes from `JsonSerializer.SerializeToElement(...)`:

```csharp
using System.Text.Json;
using Anthropic;
using Anthropic.Models.Messages;

var client = new AnthropicClient();

var response = await client.Messages.Create(new MessageCreateParams
{
    Model = Model.ClaudeOpus5_6,
    MaxTokens = 1024,
    Messages = [new UserMessageParam { Content = "Extract: Unit 4B has a burst pipe." }],
    OutputConfig = new OutputConfig
    {
        Format = new JsonOutputFormat
        {
            Schema = new Dictionary<string, JsonElement>
            {
                ["type"] = JsonSerializer.SerializeToElement("object"),
                ["properties"] = JsonSerializer.SerializeToElement(new
                {
                    unit = new { type = "string" },
                    urgent = new { type = "boolean" },
                }),
                ["required"] = JsonSerializer.SerializeToElement(new[] { "unit", "urgent" }),
                ["additionalProperties"] = JsonSerializer.SerializeToElement(false),
            },
        },
    },
});
```